`failed_check_accepted_risk` is a `status` value in Security posture results from Claude Platform's Compliance API. It appears on the `directory_sync_enabled` control in an example response, where the setting is "Off", the recommended value is "On", and the attestation's `state` is `in_force`:

```json
"status": "failed_check_accepted_risk",
"rating": "passed",
"current_value": "Off",
"desired_state": "On"
```

The `rating` here matches that of `sso_enabled`, whose `status` is plain `passed`. Only `status`, the reason for the result, separates the two cases.